Enterprise Frontier Safeguards changes where a company that offers zero data retention (ZDR) to its customers ("end customers") should keep its own Claude usage. Normally that usage goes in a third workspace, account, project, or subscription, apart from the ones for eligible and ineligible end customers. A company planning to adopt Enterprise Frontier Safeguards uses a separate organization instead, so that it moves its traffic only once. A new organization might start without Legacy ZDR, so plan its setup with the Anthropic account team before creating it.